**Autosheet bulk speed?**

Up to 1,000 rows per minute, according to Autosheet's listing in the Claude marketplace. The figure applies to row-by-row bulk processing with AI, meaning jobs in Google Sheets where AI is applied to each row in turn, such as classifying a large dataset or translating content at scale. Note the words "up to": the number is a stated maximum and comes from the listing for Talarian's plugin. The listing presents this bulk processing separately from everyday tasks such as fixing formulas or building charts.